**Comparing the PDF Viewer Plugin's Four Commands**

Four slash commands come with the PDF Viewer plugin in Anthropic's anthropics/knowledge-work-plugins repository. They all work with a live interactive viewer, but they differ in what they put on the document.

| Command | What it acts on | How it works |
|---|---|---|
| `/pdf-viewer:open` | The PDF file | Opens the PDF in the interactive viewer |
| `/pdf-viewer:annotate` | The document's content | Claude proposes and applies markup; the user reviews it |
| `/pdf-viewer:fill-form` | Form fields | Guided, interactive completion with live preview |
| `/pdf-viewer:sign` | A page | Places a signature or initials image |

The two middle commands both proceed in steps, but the unit of work differs. With `/pdf-viewer:annotate`, the unit is a section of the document: Claude walks through the text and proposes highlights, notes and stamps section by section, and the user looks over each batch in the viewer. With `/pdf-viewer:fill-form`, the unit is a single field: the user is guided through the form field by field while a live preview shows the result.

The signing command comes with a disclaimer in the plugin's README. What `/pdf-viewer:sign` adds is a visual signature, which is an image of a signature or initials placed on the page. It is not a certified or cryptographic digital signature. When a legally binding e-signature is required, the README says to use a dedicated signing service.